A data engineer at a university is designing warehouse tables for daily snapshots of how the school's Claude security controls rate. He needs the outer shape of the payload before he defines columns.

The response of the Compliance API's Security posture results endpoint, `GET /v1/compliance/organizations/{organization_id}/security_posture`, has five top-level fields:

- `type` is always `security_posture`.
- `organization_id` is the organization's UUID.
- `evaluated_at` is the RFC 3339 UTC time at which every control was evaluated.
- `comments_status` says whether attestation comments were read, with a value such as `not_enabled`. An attestation is a record that a person makes about a control, and it can have a comment.
- `controls` is an array of control objects, and it is never empty.

A natural design is a snapshot table keyed on `organization_id` and `evaluated_at`, plus a child table with one row per control.